The agent topology of Run 1 of the Claude Code Migration Kit, the Python to TypeScript port of toml 0.10.2, consisted of 1 inventory proposer, 2 skeptic reviewers, 1 fix agent, 2 bakeoff translators, 1 diff inspector and 3 implementers. The skeptic reviewers worked in separate contexts on disjoint batches. Bakeoff translator B was quarantined in a scratch directory outside the repo. Altogether the run consumed about 1.1M subagent tokens.